The Claude Duet browser runs in its own dedicated virtual machine in the cloud. Anthropic keeps that machine separate both from the model and from the cloud computers on which the agent does its work. Claude Duet does not operate the browser freely: it drives it only through a fixed set of commands, such as open this page, click here, and type this.